**Output format preferences in financial prompts to Claude**

An output format preference tells Claude how to present the results of a financial analysis. Include one in your prompt. Typical choices are a table, bullet points or a narrative. The desired format sits alongside company tickers, exact metric names and specific time periods as something that a clear financial prompt to Claude should contain.